**Releasing an MCP server by pushing a version tag**

With the example GitHub Actions automation in place, pushing a git tag that begins with `v`, for instance v1.0.0, is what sets off publication of an MCP server to the MCP Registry, a service still in preview. The job executes on an Ubuntu runner. Two settings in `.github/workflows/publish-mcp.yml` produce this behavior: the runner choice `runs-on: ubuntu-latest` and the push trigger shown here.

```yaml
on:
  push:
    tags: ["v*"]
```